A middle school science teacher, Rosa, keeps a bookmark folder of astronomy sites and checks each one before planning night-sky homework. She wants one place to ask what is coming up in the sky. Web search in the Claude apps fits, because it lets Claude answer from the live web. With a supported model such as Sonnet 5.5 selected, she clicks the "+" button in the lower left corner of the chat window and picks "Web search" so that a checkmark appears. Then she asks, "Are there any upcoming meteor showers?" A question about recent information like this one leads Claude to search the web for current data. On a Team or Enterprise plan, an Owner or Primary Owner must enable web search for the workspace first. The new Claude experience has no toggle, and Claude searches when it helps.